The raw audio format of the Zoom Video SDK for Windows is uncompressed PCM, according to the Raw Audio Capture example in the Zoom plugin from Anthropic's knowledge-work-plugins repository. The example lists a sample rate of 32000 Hz, a bit depth of 16-bit signed and little-endian byte order. The channel count is either 1 for mono or 2 for stereo.